A new procurement officer has set a Monday calendar reminder to ask his administrator to top up his Claude access, assuming it works like a prepaid card.

He can delete the reminder. In Claude for Government, his allowance comes from his seat tier, which is the allowance package an administrator has assigned to him. The seat tier gives him two usage windows, and they run at the same time. The 5-hour window limits how much he can use in a short burst. The 7-day window limits how much he can use across a whole week.

Each window refills automatically on its own schedule. He never needs to file a request or take any other action to get his allowance back.